A developer who wants to learn how a Claude agent for computer and browser use is put together, and then adapt that design, can study a codebase Anthropic published for teaching. Reading and modifying are the intended uses; pulling it in as a dependency or relying on it as a production-ready SDK are not. The project lives in the `computer-use-best-practices` folder of the anthropics/claude-quickstarts repository on GitHub, under the title "Computer and Browser Use with Claude", and it exists for instructional purposes only.